The approvals queue at a construction company allows one row per employee per month, on the assumption that a refusal ends the matter. An estimator whose ask for more Claude budget was turned down in the morning asked again after lunch, and the insert failed.

Claude Enterprise imposes no waiting time here. In the Spend Limits API, a spend limit increase request with status `denied` means an admin declined it. The member can send a new request right away, because only a `pending` request blocks a new one. The queue should key rows on each request, not on the employee and month.

A denial also does not freeze the member's limit. The `denied` status is terminal, but an admin can still raise the member's spend limit directly at any time. Through the API, `POST /v1/organizations/spend_limits` sets a per-user override and needs the `write:spend_limits` scope.